`Events`, the field of `anthropic.BetaSessionEventSendParams`, is a slice of `anthropic.BetaManagedAgentsEventParamsUnion`. It is what `client.Beta.Sessions.Events.Send` delivers to a Claude Managed Agents session in the Anthropic Go SDK (beta). The union field you set decides the kind of event: `OfUserMessage` for a user message, `OfUserToolConfirmation` for a decision on a paused tool call.

```go
// ev has OfUserMessage or OfUserToolConfirmation set
_, err := client.Beta.Sessions.Events.Send(ctx, session.ID, anthropic.BetaSessionEventSendParams{
    Events: []anthropic.BetaManagedAgentsEventParamsUnion{ev},
})
if err != nil {
    panic(err)
}
```